A garden center wants its chat assistant to tell shoppers whether a plant is in stock. The developer already has a stock-lookup function and has been pasting a description of it into the user message, hoping the model replies with something parseable.

The Claude Messages API has a dedicated place for this. A function that your own code runs is a client tool, and you declare it in the top-level `tools` request parameter. Each definition has three parts. `name` identifies the tool. `description` is detailed plain text covering what the tool does, when to use it and how it behaves. `input_schema` is a JSON Schema object defining the expected parameters.

```json
{
  "tools": [
    {
      "name": "check_stock",
      "description": "Returns the number of units in stock for one plant. Use it when a shopper asks about availability. It does not return prices.",
      "input_schema": {
        "type": "object",
        "properties": {
          "plant": { "type": "string", "description": "The common name of the plant." }
        },
        "required": ["plant"]
      }
    }
  ]
}
```